**Quiz with answer key: can this eval detect the change?**

These questions concern evals used to compare or hillclimb (iteratively improve) prompts and configurations for Claude API applications.

1. Name the four checks that establish whether an eval can detect the change being sought.
2. A pass-rate eval has 25 cases at 2 reps. Estimate its noise floor, the margin of chance in a score difference. How many cases at 2 reps would halve it?
3. A colleague's first remedy for a noisy pass/fail eval is a continuous metric. What cheaper options come earlier?
4. True or false: baseline scores are a sound way to assign cases to train.
5. Does a random train set prevent the analyzer, which reads train results and proposes fixes, from working on failures?

**Answers**

1. A noise floor small enough for the decision; train and test drawn from the same population; a mechanism that is truly wired to the score; and a headline that recomputes from raw rows.
2. The rough formula `1/sqrt(n·R)`, with n cases and R reps, gives about ±14 points. Reaching about ±7 takes 100 cases, four times as many.
3. More reps, then more cases. Moving from a binary metric to a pairwise or continuous one is a valid way to gain resolution, and it ranks third by cost.
4. False. Draw the split at random, stratified by `tags[0]`. Then compare the train and test means at baseline, and re-draw before round 1 if they disagree by more than noise.
5. No. The analyzer can still focus on the failures inside train. Hand-picking the worst cases is what does harm, because the analyzer then sees only pathological examples and tunes for the tail instead of the population.